`output_config.task_budget` is where a Claude API request declares a task budget, the advisory token allowance for a full agentic loop. Its `type` field is always `"tokens"`. Its `total` field gives the number of tokens Claude can spend across the loop. Because the feature is in beta, the request also has to include the beta header `task-budgets-2026-03-13`.

```json
{
  "output_config": {
    "task_budget": {"type": "tokens", "total": 64000}
  }
}
```